**We got `is not available for organizations with restricted compliance settings` from the self-hosted Agent Proxy. Which proxy setting did I get wrong?**

The error is about your organization's settings and not about how you configured the proxy. It means that your organization's compliance settings don't allow the self-hosted Agent Proxy. Examples of settings that can cause it are having HIPAA enabled, using customer-managed encryption keys (CMEK), or having FERPA settings. Those are examples and not necessarily a complete list. The next step for this error is to contact your Anthropic account team.